**Handover memo to the Claude Console administrator: connecting our Google Cloud workload**

Our inference worker runs on Google Cloud and will call the Claude API through Workload Identity Federation (WIF), which trades a Google-signed identity token for a short-lived access token. We need three things created in the Anthropic organization: a federation issuer, a service account and a federation rule.

Open the Workload identity page at `platform.claude.com/keys/workload-identity`, click **Connect workload** and choose the **Google Cloud** tile. The wizard creates all three resources. If you prefer the Admin API, send it the same values.

For the issuer, use discovery mode, which works because Google publishes its OpenID Connect (OIDC) discovery document publicly:

```json
{
  "name": "gcp",
  "issuer_url": "https://accounts.google.com",
  "jwks": { "type": "discovery" }
}
```

You only need this issuer once. It covers Cloud Run, GCE, Cloud Functions, App Engine and GKE with Workload Identity. When other teams ask for access, give them their own rule and keep the one issuer.

The rule decides which Google tokens are accepted. Its `match` block has an `audience` and a `claims` object:

```json
"match": {
  "audience": "https://api.anthropic.com",
  "claims": {
    "sub": "104892101234567890123",
    "email": "inference-worker@my-project.iam.gserviceaccount.com"
  }
}
```

Please include both claims. `email` is the Google service account's readable address, and `sub` is its numeric unique ID, a number Google never hands out twice. The values above are samples. Look up the real `sub` by running this command with the workload's own service account email:

```bash
gcloud iam service-accounts describe inference-worker@my-project.iam.gserviceaccount.com --format='value(uniqueId)'
```